**When a Custom-role member gets the full approval menu for a connector tool**

A member of a Claude Enterprise organization whose role is "Custom" sees every personal option for a connector tool (Always allow, Needs approval, Blocked, plus Always ask where available) under one combination alone. The organization-wide tool policy must be "Always allow," and at least one of the member's custom roles must also grant "Always allow." If either side is tighter, the tighter value wins. The result of comparing the organization policy with the highest role grant is called the member's effective ceiling.